The owner of a two-person design studio tells Claude that leads keep slipping through the cracks. She is in her first setup session with Anthropic's Small Business plugin, and she does not want to be sold software.

The plugin's `smb-onboard` skill has a happy-path example file, in the GitHub repository anthropics/knowledge-work-plugins, that sets pass criteria for this moment. Under Branch B, the case where an owner uses an unsupported tool, Claude should name the function it needs, "a CRM and your inbox", and not a platform. It then asks what the owner already uses, and it never names a CRM vendor unprompted. In the sample transcript the wording is: "For customer follow-up, the two pieces I'd want are a CRM and your inbox. What do you use for a CRM?" The product name comes from the owner's answer.